An IT lead plans to use roles to control every outside tool his staff connect to Claude, including connectors developers run on their laptops and a Cowork deployment hosted on a third-party platform.

Custom-role connector permissions on Claude Enterprise plans cover less than that. They govern the connectors the organization has added under Organization settings > Connectors, such as Slack, Google Drive or Jira, for members whose role is "Custom." Two cases sit outside them. A connector that a member runs locally on their own machine isn't governed by these permissions. Neither is Claude Cowork when it's deployed on a third-party platform.

For the third-party Cowork deployment, MDM is the tool to use instead. For organization-added connectors, he sets Always allow, Always ask or Blocked on the Connectors tab of the role editor.